**`ant auth login --scope org:admin`**

The command `ant auth login --scope org:admin` yields an OAuth access token with the `org:admin` scope, which is the credential that the Claude API's Get Federation Rule endpoint (`GET /v1/organizations/federation_rules/{federation_rule_id}`) demands.

```bash
ant auth login --scope org:admin
```

The command is one of two ways to get that token. The other is a workload identity federation rule, an authorization rule that mints OAuth access tokens for an external OIDC identity. Admin API keys are not a substitute for either.